A building permit tracker should open only a few city government sites. Its developer has pasted the same host check into several places in the browser code and wants a single spot that runs before any address is opened on Claude's request.

The browser toolset, in beta in the Python and TypeScript SDKs, offers that spot as a URL policy. It is a function passed as `url_policy` in Python or `urlPolicy` in TypeScript. Before the driver's `navigate` method runs, the SDK calls the function with two arguments: the call's context, typed `BetaURLContext`, and the URL as Claude wrote it.

Two limits apply. The developer writes the policy and is responsible for making it ready for production. The policy also checks only the URL in each `navigate` call. It isn't a network control, so the tracker still needs request interception in its driver and egress rules on its container.